Leaving every existing `import httpx` and `import httpcore` line alone is possible when an application upgrades to `anthropic` Python SDK 1.x. One process-wide switch makes those imports deliver `httpx2` and `httpcore2`; `httpx2` is the maintained fork of `httpx` that 1.x is built on. The switch has to be flipped ahead of the first import of either original module, which puts it at the top of the entry point. A library must not flip it for its users. The switch is `httpx2.alias_httpx()`.

```python
import httpx2

httpx2.alias_httpx()

import httpx     # httpx2
import httpcore  # httpcore2
```